**We're a Google Cloud shop. Could you walk me through starting the Anthropic Computer Use Demo on Vertex?**

The Vertex example has three stages: build the image locally, log in with `gcloud`, and run the container.

```bash
docker build . -t computer-use-demo
gcloud auth application-default login
export VERTEX_REGION=%your_vertex_region%
export VERTEX_PROJECT_ID=%your_vertex_project_id%
docker run \
    -e API_PROVIDER=vertex \
    -e CLOUD_ML_REGION=$VERTEX_REGION \
    -e ANTHROPIC_VERTEX_PROJECT_ID=$VERTEX_PROJECT_ID \
    -v $HOME/.config/gcloud/application_default_credentials.json:/home/computeruse/.config/gcloud/application_default_credentials.json \
    -p 5900:5900 \
    -p 8501:8501 \
    -p 6080:6080 \
    -p 8080:8080 \
    -it computer-use-demo
```

Inside the container, your Vertex region arrives as `CLOUD_ML_REGION` and your project ID as `ANTHROPIC_VERTEX_PROJECT_ID`. The `-v` line mounts the `application_default_credentials.json` file to the matching path under `/home/computeruse`. The Google Cloud credentials need appropriate permissions to use Claude on Vertex.